**Comment commands on draft pull requests**

A comment command is an instruction such as `@claude review` posted on a GitHub pull request to control Claude Code Review. Comment commands run on draft pull requests, even though automatic reviews skip drafts. An author with write, maintain, or admin permission on the repository can therefore request a review while the pull request is still a draft, before marking it ready for review.